A developer at a furniture retailer has an MCP server running and wants shoppers to pick from a list, approve a step or watch a job advance inside the chat, but she does not want to design each little interface from a blank file. The `mcp-server-dev` plugin in the GitHub repository anthropics/claude-plugins-official has a starting point for her. Its `build-mcp-app` skill, which adds interactive UI widgets rendered inline in chat, ships a reference file named `widget-templates.md`. That file holds minimal HTML scaffolds for the common widget shapes, among them a single-select picker, a confirm dialog and a progress bar for long-running work. The instruction at its top reads "Copy, fill in, ship." She copies the scaffold that fits her case and fills in her own content and behavior.